**Q: My partners won't accept a number they can't trace. If Claude values a deal from our Databricks workspace, do I get a pile of query output or an actual recommendation?**

You can get a recommendation. After collecting results from Genie (natural language to SQL), your Unity Catalog functions (custom Python or SQL logic), and AI Search (semantic document search), Claude might run a synthesis step that combines them into a valuation range, a recommended capital structure, and relevant precedents. Ideally, Claude then replies with a report that gives the valuation range and a recommended offer price, and cites the sources that led to its recommendation. This describes the ideal outcome, not a guarantee, so check that the citations are present before you circulate the report.